Claude Desktop 19.9903.1 is the minimum version to have on every device before the built-in Auto mode safety check ends on February 16, 2027, for organizations running Claude Desktop on 3P with Microsoft Foundry. After the check ends, turns in Auto mode can fail on earlier versions. Administrators who install Claude Code on SSH hosts themselves should update those hosts first.